**Finance asks whether the new AI feature counts toward the cloud contract**

A hotel booking platform has agreed to spend a certain amount with Google Cloud. Before approving a Claude-based review summarizer, finance asks the developer whether that spending will be an extra line outside the agreement.

With Claude Models on Google Cloud (Anthropic managed), the Claude API run by Anthropic and reached through a Google Cloud project, billing goes through Google Cloud Marketplace and the charges appear on the Google Cloud bill. If the company has a Google Cloud spend commitment, this usage counts toward it the way other Marketplace purchases do. Finance can apply the same treatment it already uses for Marketplace purchases under that commitment.

For the usage to be attributed to the Marketplace subscription, each calling project needs the `anthropic-managed-claude.cloudpartnerservices.goog` service enabled alongside `claude.googleapis.com`.